**Getting the best cost-versus-quality balance from advisor prompts**

Two prompt pieces used together give the strongest tradeoff between cost and quality. One governs when the executor model asks for help: the timing guidance in Anthropic's suggested coding-task system prompt, or the alternative Claude Haiku 4.5 block if you swapped it in. The other governs length: a user-message line asking the advisor model to keep guidance short. Expect the call count may climb, as it did in Anthropic's tests, where more but shorter consults still lowered overall cost. Both pieces apply to the advisor tool (`advisor_20260301`), in beta on the Claude API.